A head of design is weighing whether to ask her team to put their own changes into the live product instead of handing mockups to engineers. DoorDash tried this. Co-founder and CTO Andy Fang told Boris Cherny, creator of Claude Code at Anthropic, in an Office Hours interview that DoorDash encourages functions adjacent to engineering to adopt Claude, and that it set goals for its designers to start shipping code to production. Fang was candid about the outcome: "It didn't go 100% smoothly." He still judged it directionally very good, because it forced designers to think about how to get directly embedded into the software development process. The benefit he named was that change in how designers take part in building software.